**Q: I assumed the Windows version of the Claude Science desktop app needed WSL or Hyper-V to isolate the code it runs. We have both turned off. What was it using?**

A: It needs neither. On Windows, the Claude Science desktop app runs its sandboxed analysis processes inside a Windows AppContainer, which is the operating system's built-in app isolation. The processes run under the member's account, and a sandbox launcher that ships inside the app starts them without WSL or Hyper-V.

If your security software holds that launcher, Claude Science names the affected folder in its error message so you can add an exclusion. The standalone app has since closed, with access ending December 16, 2026 (January 8, 2027 for Enterprise), and Claude Science is now in Claude.